A developer at a podcast network sends transcripts to Claude on Amazon Bedrock from a Go service. To guess the size of a prompt before sending it, she divides the character count by a rough constant.

Token counting on the Bedrock client can replace the guess. Version 2.23.0 of the Anthropic Go SDK, released on 2026-12-16, made `Messages.CountTokens` and `Beta.Messages.CountTokens` work on a client built with `bedrock.WithConfig` or `bedrock.WithLoadDefaultConfig`. Both methods call Amazon Bedrock's CountTokens API.

AWS asks for two IAM permissions, `bedrock:CountTokens` and `bedrock:InvokeModel`, so her service's AWS identity needs both. Token counting requests leave the user profile ID out. At that release, Bedrock counted tokens for some models only, by foundation model ID, and answered 400 for any other model and for a `us.` inference profile ID.